During a schema-review session, a database assistant is meant to bring in parallel reviewers without checking with the engineer each time, yet a "thanks" or a one-word rename should not launch a team.

The fitting pattern on the Claude API is standing consent, from Anthropic's orchestration mode example, a session-level switch built on `claude-opus-5-6`. The Workflow tool's description states that while the mode is on, the model should author and run a workflow for every substantive task without asking first. The consent ends with the mode, and per-request opt-in returns.

The exception is written into the `MODE_ENTER` message, which closes with: "Work solo only on conversational or trivial turns." That message is a mid-conversation system message, so the model and platform must support those. Since fan-out multiplies token usage, enable the mode only for reviews worth the cost.